Staging works and production doesn't. A survey-export agent posts its key to the survey vendor as a form field; a script registered the staging key, while a colleague entered the production key by hand in the web Console. Production gets the vendor's own authentication error.

Claude Managed Agents uses different defaults for the two routes. A vault's `environment_variable` credential created in the Console is header-only by default, whereas an API create that omits `injection_location` enables both header and body substitution. With the body disabled, the opaque placeholder that stands in for the secret passes through literally in the form field, and the vendor rejects it. A JSON field would fail the same way.

There are two fixes. Tick body injection in the Console form, or `POST` the credential with:

```json
{"injection_location": {"body": true}}
```